# The Claude apps gateway as a deployable service

The Claude apps gateway is a server that an organization runs for itself, and developers sign in to it from Claude Code through the company's identity provider (IdP). Architecturally it is one Linux binary that keeps no state of its own and coordinates through Postgres. Whatever process an operations team already uses for stateless services applies to it. It belongs inside the organization's network, in a place where developers reach it over HTTPS and from which it can reach the IdP, and it deserves the care given to any service that holds a production credential.

The gateway ships as part of the `claude` binary, so it carries neither a separate license nor a per-seat fee. Two costs remain: inference, paid through the organization's existing commitment, and the compute that hosts the gateway.

Hosting follows from the fact that the gateway is a long-running HTTP server. Lambda and Cloud Functions don't work for that reason. Cloud Run does, provided `min-instances: 1` is set to avoid a cold OpenID Connect (OIDC) discovery.

Deploying the gateway does not make it the only route to a model. A developer who has a credential of their own can still call the provider directly, and the gateway does nothing to prevent that. Closing the path is a matter of network policy, for example blocking egress to `api.anthropic.com` from everything but the gateway. That block has a side effect: the WebFetch domain safety check calls `api.anthropic.com` from each developer's machine and breaks along with it. Setting `skipWebFetchPreflight: true` in the managed policy disables the check.